**Which Claude model has the heaviest tool use system prompt?**

Among the models with listed counts, it is Claude Opus 4.7. The tool use system prompt is the special prompt that the Claude API includes automatically when a request uses `tools`. On Claude Opus 4.7 it costs 675 tokens when `tool_choice` is `auto` or `none`, and 804 tokens when `tool_choice` is `any` or `tool`. For comparison, Claude Opus 4.6 uses 497 and 589 tokens, and Claude Opus 4.8 uses 290 and 410. Each figure assumes that at least one tool is provided in the request.